A ski resort's developer moves the lift-status service to a new network segment, and staff asking Claude about closures stop getting answers. The proxy's log contains one relevant line:

```
IP validation failed
```

In a Claude Enterprise MCP tunnel, the proxy is the part of the tunnel stack that connects to MCP servers, and it connects only to addresses inside an allowed range. It writes `IP validation failed` for any address outside those ranges. By default, the RFC 1918 private ranges are the only ones allowed.

The message tells the developer that the lift-status MCP server's new address falls outside what the proxy permits. Two fixes fit: give the server an address in an RFC 1918 private range, or allow the other address range so that the proxy accepts the new segment.